Expected versus measured cost per task, plus a statement on whether the pass rate held, is the evidence that accompanies a tested Claude API cost change. Say a team signs off on runs for moving a large reference document behind a tool. The `/claude-api cost-optimize` workflow then makes that change and reports both results. Only changes whose runs were approved can reach this status, which the report labels *applied and measured*.